**My deploy script discards the setup token whenever MCP tunnel setup fails. It just did that on a 503. Was that necessary?**

No. When the setup component of a Claude Enterprise MCP tunnel reports 503, the fix is to run setup again later with the same token. Your script should tell statuses apart instead of treating every failure alike. A new setup token is called for in other cases, for example a 403 with `Permission denied` or the message `it has no credential`. For a 503, keep the token, wait, and retry. The status appears in the setup log, where `init failed` is recorded with the cause.